**Q: I assumed the message ID only turns up when a Claude stream finishes. I'm reading the raw HTTP response and want to log it. Do I have to wait until the end?**

No, the ID is in the very first event. In the Claude API's raw Server-Sent Events (SSE) stream, `message_start` fires once at the beginning and carries a `message` object with the message metadata, including the `id`:

```
event: message_start
data: {"type":"message_start","message":{"id":"msg_...","type":"message",...}}
```

The dots abbreviate the rest of the ID and the remaining fields. Parse the JSON on the `data:` line and read `message.id`. Watch the two `type` fields: the outer one is `message_start`, the event name, and the one nested inside `message` is `message`. The closing event, `{"type":"message_stop"}`, contains no ID.